Attendees who finish the StockPilot workshop need a way to hand in the agent they reworked and to say how the session went. One pull request carries both things: the decomposed `agents/starter/agent.py` and the attendee's workshop feedback. Claude walks the attendee through committing that file and opening the pull request by following a skill named `submit-solution`, found in the anthropics/cwc-workshops repository on GitHub at `agent-decomposition/.claude/skills/submit-solution/SKILL.md`.